The elapsed-time clock, a marker such as `[elapsed 252s]` added before each Claude API request in an agent loop, has two placements within the newest `user` message. On the first request it occupies its own text block, after the task. When the message carries tool results, the clock goes at the end of the last tool result's text, with a blank line before it. These are the placements described for Anthropic's runs on Claude Opus 5.5.